**Q: I think I found a security problem in Anthropic's claude-for-financial-advisors repo. I just open a GitHub issue like for any other bug, don't I?**

Not for a security concern. The contributing guide of anthropics/claude-for-financial-advisors says to follow the repository's SECURITY.md instead of opening a GitHub issue for those. GitHub issues remain available for ordinary problems, but with a warning attached: the repository is published as a reference implementation and is not actively monitored, so an issue may not receive a response. Read SECURITY.md in the repository for how to report what you found in the Claude for Financial Advisors plugin.